# Troubleshooting: an MCP SDK is at risk of losing its tier

This entry applies to Model Context Protocol (MCP) SDKs classified under SEP-1730, the tiering proposal created on 2025-10-29. It reflects the design as accepted, and the current MCP specification and changelog take precedence on later changes.

**Symptom: a Tier 1 SDK is failing compliance tests.**
Each SDK gets a percentage score from its test results, and Tier 1 demands 100%. Relegation, meaning loss of the tier, applies when compliance tests keep failing continuously for four weeks.

**Symptom: a Tier 2 SDK's score is slipping.**
Tier 2 needs 80% compliance, so a badge reading "90% MCP Compliant" meets that bar, though not the Tier 1 bar. The relegation trigger is 20% of compliance tests failing continuously for four weeks. Tier 3 has no minimum score.

**Where the failures come from.**
All SDKs are tested by protocol trace validation. A test suite runs a scenario, collects the SDK's protocol messages, sends the trace to a validator, gets a compliance report and returns pass or fail. In the initial version of tiering these are simplified tests aimed at an example server for each SDK, so that server is what the result measures. A separate Conformance Testing RFC covers the details.

**Symptom: tests pass, but issues are piling up.**
Issues left unaddressed for two months are a separate ground for relegation. Tier 1 maintainers are held to much shorter times than that: two business days to acknowledge and triage an issue, and seven days to resolve security and critical bugs. Tier 1 also requires that the stable release and SDK versioning be clearly documented.